A parse error raised under a JSON output format, or an automated tool loop that stops sooner than expected, can share one rare cause: Claude's response didn't match the schema you defined. The beta tool runner in the Claude SDKs leaves the loop at such a turn unless your code changed the messages during it, and with JSON output it may raise the parse error in place of that exit. On models later than Claude 5.5, the mismatch is signaled by the stop reason `schema_enforcement_failed`.